Some test requests for a print shop's Claude-powered order-intake assistant come with artwork files, and the owner keeps losing track of which file goes with which message. The developer needs one document that she can skim and then read closely.

The Claude API skill's build-eval workflow (`/claude-api build-eval`) has a default markdown layout for reviewing test inputs. A table comes first, with `id`, `tags`, `expected` and the path of any attached file. One section per case follows, holding the input text in a fenced block.

````markdown
| id | tags | expected | file |
|---|---|---|---|
| p01 | banner, rush | ask for final size | art/p01.png |

## p01
```
Need this on vinyl by Saturday.
```
````

Each fence must be longer than any run of backticks in its text. If the owner already has a viewer or convention for reading prompts, the cases go there instead.